**Q: I left every write permission unchecked on the Microsoft 365 card, so nothing Claude makes can end up in OneDrive, right?**

That isn't guaranteed. In Claude for Government, the write permissions on the **Microsoft 365** card govern only the Microsoft 365 connector. In Cowork and Code, Claude can save files to a folder on the member's computer. If OneDrive syncs that folder, those files reach OneDrive, even when the connector itself is read-only.

The control for this path is a different setting. Administrators use **Allowed workspace folders** to limit which folders members can pick.